At a startup that uses models from more than one AI company, a data engineer dreads building a separate dashboard for each vendor. For Claude, he can avoid that. Claude traces on the Claude Platform follow the OpenTelemetry GenAI semantic conventions, the shared format that OpenTelemetry uses for describing generative AI activity. Because of this, Anthropic says, data from Claude and other providers works in the same tools and dashboards. The traces can come from Claude Managed Agents, the Messages API, or Anthropic SDKs, so his Claude data can sit beside the other providers' data in the dashboards he already maintains. Anthropic announced OpenTelemetry traces on the Claude Platform on October 14, 2026, in public beta.